**Why `@./templates/foo.md` misses a plugin's template**

A Claude Code plugin command that references `@./templates/foo.md` looks for the file under the current directory, which is not the same as looking inside the plugin. The plugin-dev plugin's command-development reference treats this relative form as a mistake for files that belong to the plugin. Its fix, meant for every plugin-internal path, is to anchor the reference on the environment variable holding the plugin's absolute location, `${CLAUDE_PLUGIN_ROOT}`:

```markdown
@${CLAUDE_PLUGIN_ROOT}/templates/foo.md
```